**Q: In civil mode, where does the `/claim-chart` skill get its list of elements? Does it just take a template and start mapping?**

It starts from a template but adds a check first. In `--civil` mode, the skill from the litigation-legal plugin in anthropics/claude-for-legal requires two inputs: the cause of action (or defense) and the side. It tells Claude to consult `references/element-templates.md`, a file in the skill directory, for the baseline element list. That list is only the baseline. Before any mapping begins, Claude is told to confirm the controlling pattern instruction or statute with the user.